**Still able to open an artifact after leaving a group**

Two things can explain why a person taken out of a group can still open a Claude artifact. The change may not have synced yet, since access ends shortly after it does, including for removals made in the identity provider. Or the artifact may also be shared with them directly or through a second group. Both follow from how sharing with a group works: access through it tracks who is in the group now.